In a fantasy-sports advisor, a small routine computes a fresh reasoning allowance for every message: larger for trade analysis, smaller for quick lineup checks. Long chats with the advisor never seem to benefit from prompt caching on the Claude API.

The routine is rewriting `budget_tokens`, the thinking budget, between requests. A change to `budget_tokens` or to `thinking.type` makes the cached messages miss. The cached tools and system prompt can miss as well, depending on the model.

Fixing both values for the length of a conversation removes this source of misses. When one question deserves more or less deliberation, the advisor can add guidance to the latest user message, a change that leaves the cache for tools, system prompt and messages in place.